**A slow team run with no errors**

When a run of a lead-and-helpers team takes longer than expected and nothing has failed, automatic retries in the Python `anthropic` SDK are one possible cause. On a lower rate-limit tier, those retries cost seconds on the wall clock instead of raising exceptions. The Claude Cookbook recipe "Multi-agent teams under latency pressure and budgets" is exposed to this because as many as five agents send requests to the Claude API simultaneously, which is why it asks for headroom on rate limits.